**Who does what: the SEP-2164 migration path by role**

SEP-2164 is a Final, Standards Track proposal for the Model Context Protocol (MCP), created 2026-01-28. It settled on one JSON-RPC error code for a resource that cannot be found, and its three-step migration path assigned work to three groups.

*Maintainers of an MCP SDK.* The first step asked SDKs to update the code they return for a missing resource to `-32602` (Invalid Params). An updated server answers like this, with `data` carrying the `uri` that was not found, which the proposal marks as a SHOULD:

```json
{
  "jsonrpc": "2.0",
  "id": 2,
  "error": {
    "code": -32602,
    "message": "Resource not found",
    "data": {
      "uri": "file:///nonexistent.txt"
    }
  }
}
```

*Authors of an MCP client.* The second step covered the transition period. For its duration, clients SHOULD read either `-32602` or the older `-32002` as meaning that the resource was not found. Dropping `-32002` early would miss servers that still send it.

*Editors of the specification.* The third step called for the MCP specification to document `-32602` as the canonical error code for this condition.

None of the three steps involved security work. The proposal recorded its security implications as "None," explaining that only error code values change, while access control and data exposure are unaffected.

Because SEP-2164 records the design as it was accepted, later protocol changes do not appear in it. Anyone implementing today should check the current MCP specification and its changelog, which are authoritative.